Sign in with Claude, a Beta Service, gives an app an ID token for each sign-in, and Anthropic signs every one of those tokens. The signature exists so that the receiving app can check that the token is real and came from Anthropic. Two signing algorithms are possible, ES256 and RS256, and each ID token is signed with one of them.